"We don't have anything hooked up for risk numbers," an advisor types while asking for a quarterly prep. His firm's IT contractor may have connected something without telling him.

The `/pre-meeting` skill in Anthropic's Claude for Financial Advisors plugin does not treat that remark as the check. It tells Claude to look anyway for the tools of the portfolio analytics platform (BlackRock Advisor Center, for example), before asking about a save or saying none was made.

If the tools are there, the analytics run as part of the prep and are not presented as an offer. When they need a new saved portfolio, the one thing they wait on is the advisor's agreement to that save. If the platform isn't connected, the analytics are omitted entirely, with no "pending" marker and no gap line, and the rest of the document is unaffected.